**Why to update Claude Desktop before changing the configuration**

The release that performs a user's migration from a cloud provider to Claude Enterprise is the one installed at their first opening of Claude Enterprise after the configuration change, so updates need to land on all computers beforehand. Memory raises the bar. If Anthropic has enabled memory migration for the organization, an early release may send a migrated project to the user's Claude account before its memory is copied, and that memory then isn't copied. Such organizations should deploy Claude Desktop 6.6395.0 or later, while the general minimum is Claude Desktop 4.16336.0.